"Active security risk" has a specific definition in the Model Context Protocol (MCP) Feature Lifecycle and Deprecation policy. It means a vulnerability with either a published security advisory or documented in-the-wild exploitation, for which no in-place mitigation exists. The term is the condition for expedited removal, which shortens a specification feature's twelve-month minimum deprecation window to no fewer than ninety days. A vulnerability that can be mitigated in place does not meet the definition.